`tunnel-token`, `tls.crt` and `tls.key` are the fixed keys that Anthropic's MCP tunnel Helm chart (Claude Platform research preview) reads under manual provisioning. The first belongs in the token Secret and the other two in the certificate Secret. The Secrets may be named differently from the examples below, but these keys cannot be changed.

```bash
kubectl -n mcp-tunnel create secret generic mcp-tunnel-token \
  --from-literal=tunnel-token='eyJ...'
kubectl -n mcp-tunnel create secret generic mcp-tunnel-cert \
  --from-file=tls.crt=data/tls.crt \
  --from-file=tls.key=data/tls.key
```